Kenji maintains a small booking app for music teachers. Some teachers' Zoom connections stop working because their credential simply ran out of time; others stop because the credential was withdrawn. He asks whether both cases should be handled the same way.

The Authorization Patterns reference in the Zoom plugin for Claude treats them differently in step 1 of its authorization validation flow, called "Check Token Validity." That step asks two questions about the OAuth access token, the credential an app presents with its Zoom requests:

- If the token is expired, refresh it or re-authenticate.
- If the token is revoked, re-authenticate.

An expired token has two possible remedies, while re-authentication is the only one listed for a revoked token. Kenji puts this check first in his own backend, ahead of the flow's later steps of validating scopes, checking resource permissions and executing the operation.